Slack is one of the communication tools where Claude's pattern of reading messages, researching and saving a note also applies, once the tool is connected. A sample request is: "My team's been chatting about a workshop in Slack. Read those messages, research venue options nearby, and save a planning timeline to my Notes." Saving to Apple Notes runs through an extension of Claude for Desktop on a Mac.